A university lab coordinator has a spreadsheet column of 38 research assistants who all need to join the lab's Claude Console organization. He has been sending invitations one address at a time and is only six names in.

One invitation form can take the remaining addresses together. When an Admin clicks "+ Invite" on the Claude Console Members page (platform.claude.com/settings/members), the text box accepts up to 50 email addresses, separated by commas or new lines. A list with one address per line fits that format, and so does a comma-separated one:

```
ana@example.edu, ben@example.edu, chen@example.edu
```

With 32 people left, he is under the limit of 50. He enters the addresses, selects the role for the new users from the drop-down, and clicks "Send Invites." He must be an organization Admin, since no other role can manage Console invitations.